Check A1 of Anthropic's binder-gauntlet skill tells Claude to re-predict each designed binder–target complex from sequence with at least one predictor not used in design or scoring, two if available (AF2-multimer, Boltz, Chai or Protenix/AF3-class, for example), with several seeds each. Claude records interface confidence (ipTM, interface pAE, ipSAE) and agreement with the designed pose (DockQ, interface RMSD, binder RMSD). A confident prediction in a different pose is a failure. One independent predictor means more seeds and a "single-predictor" label on section 1 of the validation dossier. With none, Claude says so and reports A2/A3/A5/A9 with the design-time predictor, marked not independent.